**Q: I tweaked my Claude prompt to fix one failing category, and that category is now perfect. Safe to ship?**

Look at the other categories first. A change that helps one kind of case can break another, so Claude Academy's Introduction to Evals course says to check every column of the eval in both the old and new runs after every prompt change, including the columns you weren't trying to fix.

Count two things. Unsupported answers, those the document doesn't back up, should drop, and no correct answer should turn wrong.

In the course's August 2026 demo, Claude Haiku 4.5 passed both checks: none of its five unsupported answers came back and no correct answers were lost. Newer models will produce different results.